A train-delay rerouting assistant plans carefully when a commuter first asks for help, then fetches live departures through a tool. If the tool reports a cancelled connection, Claude moves on with no fresh reasoning, and its developer wants it to reconsider at that point.

This is how extended thinking (the deprecated Claude API setting with a fixed `budget_tokens` budget) behaves by default: Claude thinks once per turn, at the start, and does not think after tool results. Thinking between tool calls is called interleaving, and the request gets it by sending this beta:

```text
interleaved-thinking-2025-05-14
```

The beta helps only on models where interleaving works, so the developer should confirm that the assistant's model is one of them. Claude Opus 4.6 (`claude-opus-4-6`) is not. It ignores the beta, and adaptive thinking is what to use there.